**`age` and the release archive in a self-hosted Claude Managed Agents upgrade**

`age` is an encryption tool (https://age-encryption.org), and the backup commands in a self-hosted Claude Managed Agents upgrade use it. Install version 1.4.0 or later on the machine where you run the upgrade. That machine also needs the archive of the new release. Each release is delivered as a `.tar.gz` file. These two requirements apply to Kubernetes and Docker Compose deployments alike.